**Clearing obstacles to the Claude Desktop SSH settings folder swap**

Two obstacles can block root from swapping in a new settings folder on a host for Claude Desktop SSH remote sessions, and both end with a rerun of these lines:

```bash
test -d /etc/claude-desktop-ssh.new &&
mv -fT /etc/claude-desktop-ssh /etc/claude-desktop-ssh.old &&
mv -fT /etc/claude-desktop-ssh.new /etc/claude-desktop-ssh && echo swapped
```

One is an existing `/etc/claude-desktop-ssh.old` that `mv` is unable to overwrite, which needs a new name first. The other is something mounted on the folder, which must be unmounted and also removed from `/etc/fstab`. The mount case is the one in which `mv` says `Device or resource busy`.